# Who can influence an agent: four trust questions raised by self-hosted Claude Managed Agents 0.20.0

Self-hosted Claude Managed Agents runs on your own Kubernetes cluster or Docker Compose stack. Release 0.20.0 changed who can steer an agent and what an agent can reach. Operators upgrading from 0.18.0 or earlier should answer four questions.

**Who can commit to the repository?** For sessions that use Git repositories, 0.20.0 began telling agents to follow the skills in the repository's `.claude/skills` directory. A person with commit access can therefore add instructions that agents are told to follow, so review that list of people.

**Who holds the `developer` role?** A `developer` gained the ability to set session metadata in a way that poses as someone else. This matters when one of your services trusts session metadata carried in headers or agent tokens. In that case, leave the role only with people you trust.

**Do the authorization rules still mean what they meant?** Deployments with their own authorization service must update both its rules and their server settings. Skipping this has two possible outcomes: the server doesn't start, or the rules allow more than you intend.

**Was that MCP server really removed?** Taking an MCP (Model Context Protocol) server out of a session became a two-part change. One update has to remove the server together with its toolset. An update that removes only one of them returns a `400` error, and the agent keeps its access. Code that revokes access should treat that `400` as "nothing was revoked" and resend the update with both removals.